Automatic agent selection, technology-specific agents and an emphasis on domain expertise are the three conditions that point to one layout for a Claude Code plugin's `agents/` directory. Under it, `python-expert.md` is Python-specific, `typescript-expert.md` is TypeScript-specific, `api-specialist.md` handles API design and `database-specialist.md` handles database work. The plugin-structure skill's `component-patterns.md` reference labels this pattern capability-based organization.